Sam writes the server side of a scheduling app for a chain of fitness studios. Instructors approve access from within Zoom, and Sam needs to know how the result of that approval reaches his server so that it can obtain a token.

In the Zoom Apps SDK, the `onAuthorized` event fires when In-Client OAuth authorization completes. It provides two values, `code` and `state`. The events reference in the partner-built Zoom plugin's zoom-apps-sdk skill places the token exchange on the backend, so the job of the app's handler is to send the code there.

```javascript
zoomSdk.addEventListener('onAuthorized', (event) => {
  const { code, state } = event;
  // Send code to backend for token exchange
});
```

Sam asks the front-end developer to list `'onAuthorized'` in the `capabilities` array and to register this listener after `zoomSdk.config()` succeeds.